At a dental lab, crown orders arrive on a clinic-facing website and get retyped into a desktop scheduling program. Neither application has an API, and the developer's recorded click macros break whenever a button moves.

The browser toolset and computer toolset classes in the Claude Python and TypeScript SDKs fit this job. Claude reads and operates webpages through the first and uses screenshots, mouse and keyboard through the second. Both are in beta, on select models, and work with the Messages API. The SDK includes no browser or desktop, so the developer supplies drivers (`browser` and `desktop` below) and passes them to the tool runner, which runs the agentic loop. This Python example uses Claude Opus 5.6 on the Claude API:

```python
runner = client.beta.messages.tool_runner(
    model="claude-opus-5-6",
    max_tokens=1024,
    tools=[browser, desktop],
    messages=[{"role": "user", "content": "Copy today's orders into the scheduler."}],
    stream=True,
    run_tools_eagerly=True,
)
for stream in runner:
    print(stream.get_final_message())
```